"Spend limit" is the Claude API term for the monthly cap on what API usage may cost. Its period is the month and its unit is cost, not a count of requests or tokens. The limit is part of the usage tier that an organization has been placed on. The organization can see it on the Spend limits page of the Claude Console at `https://platform.claude.com/spending/spend-limits`.